Two models with very different traffic can share one rate limit increase request on Claude Platform on AWS. The token numbers you enter apply to every chosen model, so write the differing numbers for a model in the use-case field, **What are you building, and why do you need higher limits?**. Report peaks, never daily totals, and omit cache-read tokens from the input figure, since most models don't count them toward input-token limits. The figures go under **Peak tokens per minute** on the Claude Console's **Request higher limits** form.